A value beginning with `wrkspc_` is a workspace id, and Go code supplies one when its Claude API key has no single-workspace scope. The id travels as a header configured while the client is being created. In the Go SDK, `option.WithHeader` receives the header name and the id, and the name to give it is `anthropic-workspace-id`.

```go
client := anthropic.NewClient(
    option.WithHeader("anthropic-workspace-id", "wrkspc_..."),
)
```